**Q: Does "Don't ask" in Claude Code mean it just does whatever it wants without asking me?**

It's closer to the opposite. Don't ask is a restrictive permission mode: Claude Code never prompts you, but that's because anything that would have triggered a prompt is denied automatically.

Two groups of actions still run. The first is whatever needs no approval in Manual mode, such as reading files inside your working directories. The second is the set of tools you approved in advance. An action outside both groups is auto-denied, so pre-approve the tools a task needs before starting it. The mode that skips all checks is a different one, Bypass permissions, which should be run only in an isolated container or virtual machine.